**Is there a count of sessions that Anthropic stopped trying to start a runner for in a Claude Code self-hosted environment?**

Yes. The orchestrator, the optional autoscaling process that starts runners as sessions queue, exposes `claude_code_self_hosted_orchestrator_sessions_given_up_total{cause}`. It counts the times Anthropic gave up starting a runner for a session, and the `cause` label is `lease_expiry`, `retries_exhausted`, or `hook_declined`. The series requires Claude Code v2.1.328 or later.

With several orchestrator instances, add the values with `SUM`:

```
sum by (cause) (claude_code_self_hosted_orchestrator_sessions_given_up_total)
```

That differs from `pool_pending_sessions` and `pool_active_sessions`, which are identical on every instance and call for `MAX`. Self-hosted environments are in public beta on Team and Enterprise plans.